**Can a smart report tell me if, say, code is pricier for my team to produce with Claude than content drafts?**

Yes, that comparison is what the "Cost per session by type of output" section is for. In a smart report on Claude Enterprise, it gives the average spend per session for each kind of output, so you can see which ones are cheap to produce and which are expensive. Output types include analysis, documentation, content drafts, and code. The number is a per-session average and not a total for the output type. Smart reports state cost at list price, and Claude builds them from a sample of transcripts.